**fsi-strip-profile and the PPTX skill**

The fsi-strip-profile skill creates investment banking strip profiles, meaning company profile slides with quadrant layouts, charts and tables, and it lives in the investment-banking plugin of Anthropic's anthropics/financial-services GitHub repository. A closing note in the skill directs Claude to reference another skill, the PPTX skill, for PowerPoint file creation.